**Giving a knowledge graph node a summary, facts and dates in a fixed shape**

When Claude writes up an entity for a knowledge graph, the result needs a predictable structure: some prose, a list of separate facts, and the period the entity covers. The Claude Cookbook's March 23, 2026 guide on knowledge graph construction, written in Python, stores dates as strings so that "unknown" can stand in for a start and "ongoing" for an end, alongside YYYY or YYYY-MM values. Those two date fields form a Pydantic model named `TimeRange`, which sits inside the overall schema, `EntityProfile`.

```python
class TimeRange(BaseModel):
    start: str  # YYYY or YYYY-MM, or "unknown"
    end: str  # YYYY or YYYY-MM, or "ongoing"

class EntityProfile(BaseModel):
    summary: str
    key_facts: list[str]
    time_range: TimeRange
```